# Comparison: how streams and message threads change server-side fallback

With server-side fallback (beta `server-side-fallback-2026-07-01`, on the Claude API and on Claude Models on Google Cloud, Anthropic managed), a request that sets `fallbacks` is retried on another model after a refusal. Sticky routing sends later requests for the conversation directly to the fallback model that answered. The shape of a request affects both.

| Request | Retry after a refusal | Sticky routing |
| --- | --- | --- |
| Non-streaming, no schema | Retried even at a tool-use block | Possible |
| Streaming | Not retried while a tool-use block is open | Possible, applied before the stream opens |
| Continues a message thread | The API might skip a fallback model | Never started, never used |

**What "possible" requires.** The request has to name the same model and begin with the same `system`, `tools` and messages, within the same workspace. When it is served this way, the settings from the fallback model's own entry in `fallbacks` take effect, and on a stream `message_start` carries the fallback model's name.

**The open tool block.** A stream that is refused inside a tool-use block returns the refusal with `stop_details.recommended_model` set to `null`, and no later entry runs. The block's input can be cut off.

**Other `null` refusals.** The API also returns the previous model's refusal with `null` when the refusal's category is excluded, when default routing has no model for the category, or when a compaction summary was declined. Requests with structured outputs or strict tool use have further cases in which no fallback attempt follows.